After moving a subtitle translation service from Claude Opus 4.6 to Claude Fable 5, a developer notices that the same episode scripts register as much larger. The spreadsheet of size estimates, built on the old model, is now off, although no prompt has changed.

The cause is the tokenizer, the component that splits text into tokens. Claude Fable 5 and Claude Mythos 5 use the tokenizer introduced with Claude Opus 4.7. Compared to models before Claude Opus 4.7, identical text produces roughly 30% more tokens. That figure is approximate, because the exact increase depends on the content and workload shape.

Multiplying the old estimates by 1.3 therefore gives only a rough guide. To get real numbers, send representative scripts to the Claude API's token counting API with this model setting, which measures them under the newer tokenizer:

```json
"model": "claude-fable-5"
```